Cleanup for a Claude stream gets arranged before the first event is read. In Go code that uses the Claude API Go SDK, the closing call is scheduled on the line just below `client.Messages.NewStreaming`, and this placement is shared by the text-printing pattern and the message-accumulating pattern. In the accumulating version it even precedes the declaration of the empty message. The line is `defer stream.Close()`.

```go
stream := client.Messages.NewStreaming(ctx, params)
defer stream.Close()
message := anthropic.Message{}
```